**Q: I never remember slash commands. A coworker told me I can just ask the Vercel plugin in Claude Code for things in ordinary English. Is that true?**

Your coworker is right. The Vercel plugin for Claude Code offers slash commands, namely `/deploy`, `/vercel-logs` and `/vercel-setup`, but natural-language requests can trigger its capabilities as well. The plugin's listing in the Claude plugin marketplace gives two sample phrases: "deploy my app to Vercel" and "check my deployment logs." The first asks for a deployment, which is the job of `/deploy`, the command that pushes an application to production. The second asks about logs, which `/vercel-logs` fetches and analyzes.